**Can I turn scanning off briefly and let it catch up later?**

*We have a big batch of plugins to load into Claude Enterprise. My plan: disable skill and plugin security scanning, upload everything, then re-enable it so it scans the batch. Any downside?*

There are two, and they defeat the plan. While scanning is off, members can use skills and plugins that the scan had blocked. And when you turn it back on, no scan starts for the versions added during the gap, so your batch would remain unscanned until an upload, edit, or sync brings a new version. If you want the batch checked, leave scanning on while you add it; scans usually take 1–2 minutes.